Three tags classify the diffs in a Claude API preserved-thinking migration, which removes history edits that invalidate `thinking` blocks on models such as Sonnet 5.5 and later. "Applied and measured" means the fix went in and its result was recorded. "Proposed" carries the expected effect. "Needs an eval" marks a behavior-affecting fix that has no eval yet, safety fixes aside. Every cause gets its own diff, the diffs are numbered in application order, and the report shows the share of conversations with a break before and after.